**When a plugin update fails its checks or waits for review**

Pushing a faulty commit does not remove a plugin from the Claude directory. If the new version doesn't pass validation or the security scan, the listing stays up, and the same is true when the version is held for a reviewer. In both situations the directory goes on serving the last published version, replacing it only once a newer version has been published.